The technical lead of a language school's booking app has a long wish list. Students should get lesson reminders on their phones and by email, an automated voice assistant should answer the school's line, and new accounts should be confirmed with a short code. She wonders how much of this she can ask about in one place.

With the Twilio plugin for Claude, each item is a question she can pose directly. Users can ask how to send SMS, WhatsApp, RCS (Rich Communication Services) or Twilio Email, how to make and receive calls, how to build voice AI agents, and how to verify users with OTP, meaning one-time passwords. They can also ask how to register for A2P 10DLC (application-to-person messaging over 10-digit long codes) and toll-free messaging. According to the plugin's marketplace listing, Claude responds by finding the right API, parameters and code samples.